**Which file to open in Simple Chat App: a decision guide**

Simple Chat App, found at `simple-chatapp` in anthropics/claude-agent-sdk-demos, splits its code between a `client/` directory and a `server/` directory. The first decision is which side a task belongs to.

**If the task concerns what the user sees,** look in `client/`. This is the frontend, built with React, Vite and Tailwind CSS, and Vite supplies hot reload during development.

- For the main app component, open `App.tsx`.
- For the left sidebar that shows the chat list, open `components/ChatList.tsx`.
- For the main chat interface, open `components/ChatWindow.tsx`.
- For the WebSocket hook, open `hooks/useWebSocket.ts`.

**If the task concerns the API, the agent or stored data,** look in `server/`. The backend uses Node.js, Express and WebSocket through the `ws` library, and its TypeScript is executed with tsx.

- REST and WebSocket serving is in `server.ts`, the Express server.
- The wrapper around the Claude Agent SDK is `ai-client.ts`.
- Chat session management is in `session.ts`.
- In-memory chat storage is in `chat-store.ts`.
- TypeScript types are in `types.ts`.

Questions about the agent belong on the server side, because the demo integrates the Claude Agent SDK directly on the server. A task that touches the WebSocket may involve both directories, since the client's hook is `hooks/useWebSocket.ts` and the serving end is `server.ts`.